An old chat inside an active project can outlive its retention period in Claude Desktop on third-party (3P). From version 20.10192.0, automatic deletion of idle sessions holds a project's chats and tasks until the whole project has gone unused for the period, and the project itself survives the cleanup. Earlier versions ignore project activity and go by each session's own idle time. A project's chats may be removed ahead of its tasks because two separate keys govern them: `chatSessionRetentionDays` for chats and `taskSessionRetentionDays` for tasks.